A Claude Code project belongs to one user. You can't share it with another user, and you can't merge two projects into one. A project here means the ongoing conversation where Claude coordinates related work by starting a thread for each task. Projects are in public beta on Pro, Max, Ultra, Team, and Enterprise plans.